`onInitialize` is the callback of the Zoom Meeting SDK's `IZoomSDKVideoSource` interface (the virtual camera) that hands over an `IZoomSDKVideoSender`. The implementation keeps that pointer and uses it later to send frames. In the Zoom plugin's Windows example, the pointer is stored in `video_sender_` and set back to `nullptr` when `onUninitialized` is called.

```cpp
void onInitialize(IZoomSDKVideoSender* sender,
                  IList<VideoSourceCapability>* support_cap_list,
                  VideoSourceCapability& suggest_cap) override {
    video_sender_ = sender;
}

void onUninitialized() override {
    video_sender_ = nullptr;
}
```